# Code review: an `env` block for Claude Code server-managed settings

An Owner on a Claude for Enterprise plan proposes this payload for server-managed settings, the policy that Claude Code fetches from Anthropic's servers (also available on Claude for Teams). Values are placeholders.

```json
{
  "env": {
    "ANTHROPIC_BASE_URL": "https://llm.example.com",
    "ANTHROPIC_PROFILE": "work",
    "ANTHROPIC_FEDERATION_RULE_ID": "<rule-id>"
  }
}
```

**`ANTHROPIC_BASE_URL`: expect a delay on cached launches.** Routing and provider variables in the cached `env` block don't take effect until the server confirms the payload for that session. That covers this variable, `CLAUDE_CODE_USE_BEDROCK`, `CLAUDE_CODE_USE_VERTEX` and endpoint URLs such as `ANTHROPIC_BEDROCK_BASE_URL`. Credentials such as `ANTHROPIC_API_KEY`, `ANTHROPIC_AUTH_TOKEN` and `CLAUDE_CODE_OAUTH_TOKEN`, along with `CLAUDE_CONFIG_DIR`, are held back the same way.

**`ANTHROPIC_PROFILE` and `ANTHROPIC_FEDERATION_RULE_ID`: remove both.** From v2.1.223, cached values for `ANTHROPIC_PROFILE`, `ANTHROPIC_CONFIG_DIR`, Workload Identity Federation variables (this one and `ANTHROPIC_IDENTITY_TOKEN`, among others), `HOME`, `XDG_CONFIG_HOME`, `APPDATA` and `USERPROFILE` are withheld pending confirmation. Moving the two lines into an endpoint-managed `env` block (MDM or `managed-settings.json`) is not a fix. On a direct connection to `api.anthropic.com`, Claude Code looks for profile and federation credentials before either block applies and can miss values set there. In sessions that support these credentials, define the variables in the shell or service that starts Claude Code.

**Federation changes the delivery channel.** The settings fetch doesn't use federation, so policy for machines on federation credentials belongs in endpoint-managed settings.

**Timing of the cleanup.** Most updates reach running sessions without a restart, but removing a variable from `env` applies only at the next launch. OpenTelemetry exporter configuration and the `model` key also wait for a relaunch.